**The lever sweep on top of the frontier configuration**

The lever sweep in the Claude Cookbook's "Cost Optimization on the Claude API" notebook (August 9, 2026) comes after the Pareto-optimal model and effort setting has been found. It starts from that frontier configuration, Sonnet at medium effort with prompt caching, and adds the remaining cost levers: prompt caching, input token management, agent-loop efficiency and output token management. The claims-adjudication eval is then rerun to show what each lever does to cost and to pass rate. Rows for the advisor and subagent-routing configurations are carried over as previously measured, without a rerun.